**Worked example: a water tracker and a new iPhone**

Priya is on the Pro plan, one of the three plans (Pro, Max, and Ultra) where custom Home Screen widgets in Claude for iOS are in beta. Some weeks ago she asked Claude in a chat, "Make me a water tracker widget," and she has built up a streak. Now she is replacing her iPhone.

**What she expects.** She assumes a device backup will carry the streak over. It won't. Counts, streaks, and lists entered into a widget are saved only on the device where they were entered, with no sync and no place in backups. A widget can send such values to an allowed site, a connected app, or Claude, but the saved data itself doesn't move between devices.

**What happens.** On the new phone she signs in and opens the Claude app, and the widget comes back. The streak is gone. She may have to add the widget to the Home Screen again, and any widget that needs access may need another tap on "Allow."

**Other routes to the same loss.** Signing out, an expired session, Log out of all devices, or deleting the Claude app would also have erased her entries, with the widget returning empty after she signed in or reinstalled. Deleting the widget or its artifact erases entries too.

**One setting to review.** Claude tries to mark values like money, health, and messages as private, though it can miss some. iOS hides marked values on a locked device only when Lock Screen Widgets is turned off in Settings > Face ID & Passcode.